Watching for suspiciously large score jumps will not catch every grader fault while a Claude-powered app is being tuned on an eval. A stale canonical answer, or a rubric that is slightly off for a single feature, has a quieter symptom: that feature stays where it is whatever content is added for it. The check that showed the eval was sound at the outset does not rule this out later. In eval hill-climbing the pattern goes by the name mid-run grader drift.